Every few weeks, the team behind a property-management helpdesk ships changes to its internal MCP (Model Context Protocol) server: a tool for scheduling repairs appears, or an old one changes its inputs. The developer wants a release checklist so the helpdesk agent stays in step.

The agent runs on Claude Managed Agents (beta) with a self-hosted sandbox. Its worker, the process that executes tool calls inside that sandbox, wraps the MCP server's tools as custom tools. Whenever the server's tools change, the checklist has two steps:

1. Declare the tools again, either on the agent or on an idle session by updating the agent configuration.
2. Restart the worker.

Both steps matter. The declarations are what Anthropic receives as tool definitions, while the worker reads the server's tool list only once, when it starts, and cannot add tools to a running session.